**A gap in the checkout timeline**

An online bike shop's checkout sometimes feels slow. The team's monitoring view draws each step as a bar, with the database and the payment call in plain sight, but the moment when Claude writes a sizing tip is an unexplained blank. A developer asks what has to be in place for that step to show up.

The Anthropic TypeScript SDK supports OpenTelemetry tracing. It emits a span, the record of one operation within a trace, for each request that it sends. This depends on a condition in the application: the app must have registered an OpenTelemetry tracer provider.

So the first thing to check is whether the checkout service registers a provider. Once it does, the sizing-tip request gets its own span. Getting those spans to the shop's observability platform is covered by Anthropic's guide "Set up OpenTelemetry with the Anthropic SDK".